**`memoryStoreID`, `memoryID` and `memoryVersionID` in the Anthropic Go SDK (beta)**

`memoryStoreID`, `memoryID` and `memoryVersionID` are the three string arguments that can follow `ctx` in the beta `Memories` and `MemoryVersions` services under `client.Beta.Bedrock.MemoryStores` in the Anthropic Go SDK. Each method takes exactly one of them.

- `memoryStoreID`: `Memories.New`, `Memories.List`, `MemoryVersions.List`
- `memoryID`: `Memories.Get`, `Memories.Update`, `Memories.Delete`
- `memoryVersionID`: `MemoryVersions.Get`, `MemoryVersions.Redact`

```go
client.Beta.Bedrock.MemoryStores.Memories.List(ctx, memoryStoreID, listParams)
client.Beta.Bedrock.MemoryStores.Memories.Get(ctx, memoryID, getParams)
client.Beta.Bedrock.MemoryStores.MemoryVersions.Redact(ctx, memoryVersionID, redactParams)
```